NumbersGame, a bookkeeping plugin for Claude, works through two named components: the NumbersGame MCP servers (MCP stands for Model Context Protocol) and a skill called NumbersGame Wizard. Its listing in the Claude plugin marketplace identifies these servers and this skill as the means by which the plugin does QuickBooks Online and Xero bookkeeping inside Claude.